`get_outbound_web_identity_federation_info()` on the boto3 IAM client is the programmatic way, in Python, to retrieve an AWS account's STS issuer URL, a value that Claude Workload Identity Federation (WIF) needs. It applies once outbound web identity federation has been enabled for the account.

```bash
python3 -c "import boto3; print(boto3.client('iam').get_outbound_web_identity_federation_info())"
```

The AWS console shows the same URL on **IAM > Account settings**, in the field labeled **Get Token Issuer URL**.